**Tool Reference: The Tracy AI Interviewer Plugin for Claude**

Qode's AI interviewer, Tracy, appears in the Claude marketplace at claude.com/marketplace/plugins/tracy-at-qode. It arranges one-to-one AI video and audio interviews in which each participant has a natural two-way conversation. Its listing names 14 tools, grouped below by the verb that opens each name.

| Opening verb | Tools |
|---|---|
| create | `create_interview`, `create_top_up_link` |
| get | `get_balance`, `get_interview`, `get_open_link`, `get_results` |
| invite | `invite_participants` |
| list | `list_interviews`, `list_participants`, `list_templates` |
| set | `set_host_name`, `set_open_link` |
| suggest | `suggest_interview` |
| update | `update_interview` |

Several rules in the listing describe how the plugin operates.

**Account and scope.** The plugin needs a Tracy AI Interviewer account, which comes into being when a user signs in from Claude for the first time. Whatever Tracy AI Interviewer reads or changes is limited to that user's own interviews.

**Confirmation before sending.** The host, meaning the person running the interview, has two ways to bring people in: email invitations or a public link that can be posted anywhere. Nothing goes out until Tracy has displayed a preview of who will receive what, and it proceeds only once the host has confirmed.

**AI notice.** Every invitation and every interview opens with a fixed notice telling the participant that they are speaking with an AI. The host cannot remove this notice.